**Q: How many methods does `StorefrontBackend` require in commerce-agents?**

Eleven. `StorefrontBackend` is defined in `backend.py` of the `shopping_agent` package, which lives at `shopping-agent/core` in Anthropic's anthropics/commerce-agents repository. It has 11 required methods, plus three more: `get_account_context`, `get_disclosure` and `checkout_handoff`.

This is the piece that a business implements when it deploys the shopping agent, the customer-facing agent that it embeds in its app. The only other thing a deployment provides is a `ShoppingAgentConfig`, and the remainder of the package is used unchanged. The same `backend.py` module also holds `NotOffered` and `Unavailable`, which mark two different reasons an item cannot be supplied.